**Q: Where do I set proxy ports for sandboxed network requests in the Python Agent SDK? I need both HTTP and SOCKS.**

Both go in `SandboxNetworkConfig`, the dictionary under the `network` key of the sandbox settings. `httpProxyPort` sets the HTTP proxy port for network requests, and `socksProxyPort` sets the SOCKS proxy port. Each is an `int` with a default of `None`, and each is optional, so you can set one or both. The port numbers below are placeholders to replace with your own.

```python
from claude_agent_sdk import ClaudeAgentOptions

options = ClaudeAgentOptions(
    sandbox={
        "enabled": True,
        "network": {"httpProxyPort": 8080, "socksProxyPort": 1080},
    }
)
```

These settings apply to sandboxed Bash commands when `enabled` is `True`.